**Q: Where do I see which skills I can get for Claude?**

Go to the skills page in Claude, click "+", and then click "Browse skills". That opens the directory, where you can discover the available skills. Skills are folders of instructions, scripts, and resources that Claude loads dynamically to do specialized tasks in a repeatable way.

The Skills Directory features professionally built skills from partners like Notion, Figma, and Atlassian. Skills are offered on the Free, Pro, Max, Ultra, Team, and Enterprise plans, and the feature requires code execution to be enabled.